**Self-test: the MCP connector and programmatic tool calls in the Anthropic Go SDK**

These exercises cover two Claude API features. The MCP connector (beta) attaches an MCP server's tools to a request. Programmatic tool calling applies to tools that set `AllowedCallers` on `anthropic.ToolParam`.

**1. A developer plans to use the MCP connector through `client.Messages.New`. What has to change?**
The connector is beta, so the method is `client.Beta.Messages.New`, the parameter type is `anthropic.BetaMessageNewParams`, and the request includes:

```go
Betas: []anthropic.AnthropicBeta{anthropic.AnthropicBetaMCPClient2025_11_20},
```

**2. Declare a server named `my-server` at `https://mcp.example.com/mcp`.**

```go
MCPServers: []anthropic.BetaRequestMCPServerURLDefinitionParam{
    {URL: "https://mcp.example.com/mcp", Name: "my-server"},
},
```

A `BetaMCPToolsetParam` in `Tools` must name this same server.

**3. Which block shows whether an MCP tool reported an error?**
While iterating over `response.Content` with a switch on `block.AsAny().(type)`, the `anthropic.BetaMCPToolResultBlock` case has `IsError`, and `b.JSON.Content.Raw()` yields the raw result. The call itself is an `anthropic.BetaMCPToolUseBlock`, which has `ServerName`, `Name` and `Input`.

**4. A programmatic tool call is pending, and the reply is built with no `Container` value. What happens?**
The API rejects that request. The follow-up to a pending call has to carry the container id:

```go
Container: anthropic.MessageCreateParamsContainerUnion{OfString: anthropic.String(id)},
```

**5. May the user message in that follow-up add a sentence of text after the results?**
No. When a request answers a pending programmatic call, `tool_result` blocks are the only content its user message may hold.

**6. Which of the two features needs a beta header?**
Only the MCP connector is beta. Programmatic tool calling uses a plain field and needs neither a beta namespace nor a header.